**Worked Example: From Raw Activity to a Project Heading in the Enterprise Search Digest**

The digest skill in Anthropic's Enterprise Search plugin includes a sample topic group for a project called Aurora. The `~~` names in it are placeholders for the user's connected tools.

```
## Project Aurora
- ~~chat: Design review thread concluded — team chose Option B (#design, Tuesday)
- ~~email: Sarah sent updated spec incorporating feedback (Wednesday)
- ~~cloud storage: "Aurora API Spec v3" updated by Sarah (Wednesday)
- ~~project tracker: 3 tasks moved to In Progress, 2 completed
```

**Gathering.** The first two lines come from chat and email. In chat, Claude is told to search for messages that mention the user with `to:me`, check the user's channels, look for threads the user took part in and spot new messages in key channels. In email, it is told to search recent inbox messages, identify threads with new replies and flag emails carrying action items or questions for the user.

**Categorizing.** The skill defines four categories:

- *Action Items*: direct requests such as "Can you...", "Please..." or "@user", tasks assigned or due soon, questions awaiting a response, and review requests.
- *Decisions*: conclusions reached in threads or emails, approvals or rejections, and policy or direction changes.
- *Mentions*: references to the user, and discussions of the user's projects or areas.
- *Updates*: status changes on followed projects, document updates in the user's domain, and completed items the user was waiting on.

The choice of Option B is a conclusion reached in a thread, which matches the definition of a decision.

**Grouping.** Four different tools contributed, yet the lines share one heading, because the skill calls for organizing by topic, project or theme rather than by source.